`CLAUDE_CODE_FORCE_TERMINAL_IMAGES` is a Claude Code variable for users who see a mod's `Image` element as dimmed `alt` text even though their terminal draws kitty graphics protocol images with Unicode placeholders. Those users can set it to `1`. It shouldn't be set inside GNU screen, inside tmux older than 3.3, in a tmux popup, or with tmux's `allow-passthrough` option off. In those setups the user gets no picture, and a box replaces the `alt` text.